A graduate student writing about corporate AI adoption wants to know how an executive views later model releases once a first deployment has gone well. She needs a direct quotation with a name and title.

Nhung Ho, Vice President of AI at Intuit, provides one in Anthropic's case study on the company: "We are incredibly excited about Anthropic's current Claude models and future developments, as each advancement has the potential to unlock more capabilities."

The remark looks ahead from Intuit's use of Claude to power federal tax explanations in TurboTax, where the company saw higher helpfulness ratings and an increased conversion rate for successful federal filings. In quoting it, the student should keep Ho's wording: each advancement "has the potential" to unlock more capabilities, which expresses an expectation.